A climate researcher named Ingrid keeps her notebooks in a repository that uses `nbstripout` as a git filter. Working with Claude Code in a cloud session, she opens the view of what changed and finds her notebook listed with nothing to read. She suspects a fault.

The empty view is a documented change. Claude Code 2.1.348 changed diff views in sandboxed, cloud and Remote Control sessions to show no content for files that the repository's own git filters change. Notebooks under `nbstripout` are the example the changelog gives.

Two conditions have to meet: the session is sandboxed, in the cloud or under Remote Control, and the file is one that the repository's own git filters alter. Ingrid's notebook in a cloud session meets both.